**Q: I thought plugin skills in Claude Cowork were fixed. I've just spent a session getting my feedback brief right. Is there any way to keep that?**

They aren't fixed. A plugin skill, such as `/synthesize-research` from the Product Management plugin, is a starting point that you can customize with your own practices and expertise. You can also save what you did in a task as a skill of your own. This prompt covers both options:

```
Make what we've done in this task so far into a skill, or edit the /synthesize-research skill with my feedback.
```

After a few minutes of conversation, the skill runs with your standards from then on.